**Q: Do I add a service account to a workspace through `Workspaces.Members` in the Anthropic Go SDK, or is there something separate?**

The Anthropic Go SDK (anthropic-sdk-go) has a dedicated service for this: `client.Organization.Workspaces.ServiceAccounts`. Its `Add` method takes a context, the workspace ID string, and an `anthropic.OrganizationWorkspaceServiceAccountAddParams` body. It sends POST /v1/organizations/workspaces/{workspace_id}/service_accounts and returns `*anthropic.ServiceAccountWorkspaceMember` with an error. To see the service accounts in a workspace, call `List` with a context, the workspace ID string, and an `anthropic.OrganizationWorkspaceServiceAccountListParams` query. That call is a GET on the same path and returns `*pagination.PageCursor[anthropic.ServiceAccountWorkspaceMember]` with an error.

```go
var body anthropic.OrganizationWorkspaceServiceAccountAddParams // the account to add
added, err := client.Organization.Workspaces.ServiceAccounts.Add(ctx, workspaceID, body)

accounts, err := client.Organization.Workspaces.ServiceAccounts.List(
	ctx, workspaceID, anthropic.OrganizationWorkspaceServiceAccountListParams{},
)
```